# Recipe: turn an XML log into a downloadable summary image

**You need:** the Anthropic Python SDK, an XML file and a model that supports the code execution tool, here `claude-opus-5-6`. The same steps suit CSV, JSON, Excel (`.xlsx`, `.xls`), text files like `.txt`, `.md` or `.py`, and JPEG, PNG, GIF or WebP images, since the sandbox's Python environment can process all of these.

```python
from pathlib import Path
import anthropic

client = anthropic.Anthropic()
file_object = client.files.upload(file=Path("events.xml"))

response = client.messages.create(
    model="claude-opus-5-6",
    max_tokens=4096,
    messages=[
        {
            "role": "user",
            "content": [
                {"type": "text", "text": "Chart events per hour with matplotlib and save it as output.png"},
                {"type": "container_upload", "file_id": file_object.id},
            ],
        }
    ],
    tools=[{"type": "code_execution_20250825", "name": "code_execution"}],
)

for item in response.content:
    if item.type == "bash_code_execution_tool_result":
        if item.content.type == "bash_code_execution_result":
            for block in item.content.content:
                name = client.files.retrieve_metadata(block.file_id).filename
                client.files.download(block.file_id).write_to_file(name)
```

**Going in.** The upload happens first, through the Files API, and yields an ID. The `container_upload` block carries that ID in the user message, and the code execution tool has to be listed in the same request.

**In the sandbox.** Claude creates a Python script with the file operations sub-tool, then runs it through a Bash command on the container's pre-installed Python. Both capabilities come with the tool, so Claude can view or edit the script and run it again within this one request.

**Coming out.** IDs of generated files sit two levels down. The loop keeps blocks of type `bash_code_execution_tool_result`, confirms that the inner type is `bash_code_execution_result`, and reads each `file_id` from the inner `content` list. The metadata call supplies the filename for the download.

**If nothing downloads.** Only files at the top level of the command's output directory, `$OUTPUT_DIR`, are returned. Files written elsewhere remain in the container.